**Comparison: which Claude updates need someone to act**

Updates in Claude's changelog differ in who has to do something before they take effect. Four of them show the range, from no switch at all to an application.

| Update | Who acts | Conditions |
|---|---|---|
| Refreshed look in Claude for iOS | Nobody turns anything on | iOS 26 or later and an up-to-date app |
| Computer use | An Owner or Primary Owner | Team and Enterprise plans, in beta, gradual rollout |
| Microsoft Purview sensitivity labels | The organization picks labels | Enterprise plans, public beta, best-effort basis |
| Defense Access in the Cyber Verification Program (CVP) | An applicant | Data retention is required |

The iOS design refresh asks the least of the user. It has no toggle, and it arrives gradually on devices that have iOS 26 or later and a current version of the app.

Computer use works the other way. Even as the beta reaches Team and Enterprise plans, the feature stays off until an Owner or Primary Owner enables it for the organization.

The Purview feature depends on a selection instead of a single switch. After an organization chooses sensitivity labels, Claude won't read the content of Microsoft 365 files and email carrying them. That behavior is best-effort, and the public beta is rolling out on Enterprise plans.

The CVP entry involves applying. The program is accepting constrained product applications for Defense Access, with data retention as a requirement.